An attribution analysis sometimes ends with a list of accounts that a sales team could act on, and that list can be kept in Common Room as a segment of organizations. Offering to save it is the job of Step 6, the last step of roi-attribution, a skill for connecting rep actions to Salesforce opportunities. Claude is told to raise the option only if the resulting list is worth acting on. The skill ships in the partner-built Common Room plugin within Anthropic's knowledge-work-plugins repository.